**I've spent months tuning Claude Code on my machine: my ~/.claude folder, my settings.json, local MCP servers, shell variables. I assume all of that follows me when I tag @Claude in Slack?**

It doesn't. A Claude Tag session runs in a sandbox that can't read your machine, so your `~/.claude` directory, your personal `settings.json`, your shell environment and the MCP servers you configured locally never load into it. None of that tuning is lost: it still applies whenever you run Claude Code in your terminal. For most of these settings, Claude Tag has a counterpart that an admin sets for the whole Slack channel, such as connections to external services or environment variables. A few have no counterpart at all. Effort level, for example, isn't configurable.